Claude Code appears in the Claude product matrix, a comparison table in Anthropic's Claude Cowork product guide, as the surface best suited to agentic coding inside a repo (a code repository). That work covers building, refactoring and testing. The matrix names developers as the primary users and says Claude Code runs in the terminal and the IDE (integrated development environment). Its example task reads "Refactor this module and run the tests."